Amara maintains a web app and wants her repository to carry two extra tools for Claude Code: a search over the Claude Code docs that is hosted online, and a browser that runs on each developer's machine. She prefers one file to a list of commands.

She can write `.mcp.json` in the project root. It names each MCP (Model Context Protocol) server under a top-level `mcpServers` key:

```json
{
  "mcpServers": {
    "claude-code-docs": {
      "type": "http",
      "url": "https://code.claude.com/docs/mcp"
    },
    "playwright": {
      "type": "stdio",
      "command": "npx",
      "args": ["-y", "@playwright/mcp@latest"]
    }
  }
}
```

The fields depend on the server type. An HTTP server needs `url`, the endpoint Claude Code connects to. A stdio server is a local program that Claude Code starts as a subprocess, so `command` and `args` spell out what to run. The Playwright server runs through `npx` and requires Node.js 18 or later.